A wedding photographer wants Claude to clear duplicates out of a folder of shoots, but she is nervous that an original could vanish without her noticing.

When she connects the folder in Claude Desktop, meaning that she gives Claude access to read, organize, and create files there, a default safeguard applies. Claude asks before permanently deleting files in folders she has connected.

The safeguard has limits. It doesn't cover computer use, the feature in which Claude operates apps on the computer by clicking, typing, and navigating the screen. It also doesn't cover the files that a task keeps for itself, whether they are in the cloud or on her computer. If she wants the confirmation before a permanent deletion, she has Claude do the cleanup through the connected folder and not by clicking through her photo app. Claude Desktop must stay open while Claude works on the folder.